Staff at a community orchestra ask their planning assistant about the season handbook all week, and the code attaches the same document to every Claude call. The orchestra also has a house method for writing program notes, currently pasted into prompts by hand.

Two parts of the Claude API store a developer's own resources. The Files API uploads and manages files for use across multiple API calls, which fits the handbook. The Skills API creates and manages custom agent skills, which fits the program-note method.

```http
POST /v1/files
GET /v1/files
POST /v1/skills
GET /v1/skills
```

The developer uploads the handbook once through `/v1/files` and reuses it in later calls, then packages the writing method as a custom skill through `/v1/skills`. Neither API appears among the Claude API's beta APIs.